**Capacity planning note: which Fable and Mythos models share a rate limit on Claude Platform**

Spreading traffic over several model ids adds headroom only when those ids draw on different rate limits. The Fable and Mythos models group as follows.

| Rate limit | Models that draw on it |
|---|---|
| Its own | Claude Fable 5.2 (`claude-fable-5-2`) |
| Shared pool | Claude Fable 5.1 (`claude-fable-5-1`), Claude Fable 5 (`claude-fable-5`) |
| One combined limit | Claude Mythos 5.2, Claude Mythos 5.1, Claude Mythos 5 |

A service that splits requests between Claude Fable 5.1 and Claude Fable 5 consumes one pool, whereas requests to Claude Fable 5.2 count separately. The Mythos line has no such split: moving from `claude-mythos-5-1` to `claude-mythos-5-2` stays inside the same combined limit. Priority Tier is not an option on Claude Fable 5.2 or on Claude Fable 5.1.

Mythos capacity belongs in a plan only if the organization has access. Claude Mythos 5.2 is the same model as Claude Fable 5.2, matching its capabilities, limits, per-token pricing and API behavior, including the history-editing check (a check on edits to earlier turns) enforced for every account. Only organizations verified through Anthropic's verification programs, such as the Cyber Verification Program, can call it, and everyone else uses `claude-fable-5-2`. It runs on the Claude API and on Claude Models on Google Cloud (Anthropic managed). The docs don't list it for Claude Platform on AWS, so confirm any other platform on the model's docs page.

The earlier Claude Fable 5 and Claude Mythos 5 (`claude-mythos-5`) are still served and selectable by id. Their tier, limits and per-token prices equal those of Claude Fable 5.1, apart from cache reads at $1 per million tokens instead of $0.25. New work should prefer `claude-fable-5-2`.